Three conditions together add an extra step when enabling the beta Enterprise Frontier Safeguards (EFS) on Claude Models on Google Cloud (Anthropic managed): existing EFS access, a Business Associate Agreement (BAA) with Anthropic, and a Legacy Zero Data Retention (ZDR) arrangement. The step repeats for every workspace where such an organization turns EFS on. It takes the form of a required checkbox about protected health information in the Claude Console.